The default effort level on the Claude API is not the same for every model. Effort controls how many tokens a Claude model spends on thinking, text and tool calls, and a request that leaves it out gets the default of whichever model it targets. Because those defaults differ, code should set effort explicitly. The level in use is then one the developer chose.